**Q: How does Anthropic's lesson differentiation skill decide what kind of historical material each group of students starts with?**

A: The social studies reference file of the `k12-lesson-differentiation` skill, in the GitHub repository anthropics/k12-teacher-skills, sets a source complexity entry point for each of three proficiency tiers. The Below tier starts Concrete/Visual: a photograph, map, artifact or heavily annotated short excerpt, with 1 source and a scaffolded analysis frame. The At tier is Representational/Textual: a leveled text or lightly annotated primary source, with 1–2 sources and structured questions. The Above tier is Abstract/Argumentative: full primary source(s) or a complex secondary text, with 2–3 sources and an open synthesis or argument task.